Two versions of the Claude API bash tool exist, and the model you call separates them. For the October 2024 Claude Sonnet 3.5 model, now retired, there was `bash_20241022`; it works with no other model, needs `anthropic-beta: computer-use-2024-10-22`, and is reachable only through the beta namespace of the SDK. For Claude Sonnet 3.7 (also retired) and every later model, including all current ones, a header-free version applies. Anything built today should declare it, as in this Python `tools` entry:

```python
{"type": "bash_20250124", "name": "bash"}
```